Practice sessions feel closer to real calls when learners stay in the flow and aren't left waiting for a reply. Quicker responses brought that effect to the sales roleplay platform Yoodli once Claude Haiku 4.5 took over the live conversation. According to Anthropic's case study, conversation quality stayed at the level that Claude Sonnet, the model used before, had already established; the difference lay in how the interaction felt.